Community radio stations generate show notes with a tool that runs several background workers. One worker renews a station's credential while another still holds the old one, gets rejected, sees "revoked" in the message and emails the station a goodbye note. The station never left.

In linked billing, the Claude Platform OAuth beta for billing Claude API requests to a customer's Claude organization, an access token stops working with a 401 `authentication_error` once it expires, is replaced by a refresh or is revoked. A refresh also revokes the earlier token, so "revoked" in `error.message` doesn't alone show that the connection, the record tying the organization to your user profile, has ended.

Have the worker resend with the newest access token or refresh. Relink only if the profile shows **Unlinked**, you hold no refresh token, or the refresh returns `invalid_grant`.